**Hardening, egress, and git for a fleet of Claude Code runners**

A team that operates its own runners for Claude Code sessions has to harden them, control their egress (the outbound traffic they can send), and handle git across the fleet. Those three concerns are what production deployment of self-hosted environments consists of. When the runners also use the self-hosted Agent Proxy, which is in public beta, a finished setup has them run as a non-root user and reach only what the runner egress rule allows.